Every Anthropic client SDK for the Claude API shares a common set of features, whether the language is Python, TypeScript, C#, Go, Java, PHP, Ruby, or Rust (in beta). Each one provides interfaces idiomatic to its language and type safety. Support for streaming, retries, error handling, and OpenTelemetry tracing is built into all of them.